A career-coaching service has open threads on Claude Sonnet 5.5 for some clients and on Claude Opus 4.8 for others. It plans to reword the system prompt on the day that all threads move to Claude Opus 5.6, and asks which threads could break.

The answer depends on the starting model. The Claude Opus 5.6 prefix check verifies that the `system` prompt, `tools`, and messages before a returned thinking block are unchanged. For conversations from Claude Opus 5.5, Claude Sonnet 5.5, or Claude Sonnet 5.6, it also covers thinking blocks from before the switch, so the Claude Sonnet 5.5 threads are exposed.

For conversations from Claude Opus 5, 4.8, 4.7, 4.6, 4.5 or 4.1, or Claude Sonnet 5, an edit can fail only if the conversation already has blocks from a model with preserved thinking, such as Claude Opus 5.6. The Claude Opus 4.8 threads are at risk once they hold such blocks.